**Briefing for support staff: what end customers ask about EFS**

Our product serves Claude through Claude Models on Google Cloud (Google managed) with Enterprise Frontier Safeguards (EFS), a beta (Preview in Google Cloud's terms) under which retained prompts and responses go to our own Cloud Storage bucket. Each end customer has a user profile. Use these notes when tickets arrive.

**"Who decides whether we're eligible?"** We download Anthropic's eligibility list and match the company against it before making a profile. A company that isn't listed gets raised with our Anthropic account team.

**"Why can't we start yet?"** Have engineering retrieve the profile and read `programs.efs.status`. Requests begin at `active`. With `pending`, we check again later. With `rejected`, that end customer can't use EFS.

**"We were just set up and see `storage_not_approved`."** Engineering should confirm that the request names an active profile. Fresh profiles can take a minute or more to reach Google Cloud.

**"Is the outage only us?"** Not if the cause is storage or encryption. All end customers in our project share one bucket and key per region, so a failure reaches every end customer who uses that bucket or key. It reaches no one else.

**"Why did our requests stop?"** Two storage-related causes are possible:

- An unavailable key can cause refusals on any Claude model within about an hour, lasting until the key works again.
- An unavailable bucket causes refusals on the models EFS covers, after a grace period of up to 24 hours.

Escalate a suspected bucket problem at once. We need to restore access and tell the account team right away, and records that can't be written within 72 hours are lost.